**What a model switch costs late in a long session**

A true-crime research assistant keeps hour-long conversations with authors and uses prompt caching, which reuses a stored prompt prefix to cut time and cost. Occasionally a safety classifier declines a request deep into a session, and the app retries on a different Claude model. The developer's cost estimate has a worrying line: writing the whole history to the cache again for the second model.

Fallback credit on Claude Platform addresses that line. It bills the retry of a refused request on another model as if the conversation had been on that model from the start. The result is that you do not pay the prompt-cache write twice. The credit is tied to a specific case, the retry of a request that was refused, and that is the case this assistant is in.